`SDKThinkingTokensMessage` is emitted by the TypeScript Agent SDK while a thinking block is being produced, redacted blocks included. It requires Claude Code v2.1.153 or later. `estimated_tokens` is a running estimate of the thinking tokens generated so far in the current block, and `estimated_tokens_delta` is the increment that this frame adds. Both numbers are estimates intended for progress display.

```typescript
type SDKThinkingTokensMessage = {
  type: "system";
  subtype: "thinking_tokens";
  estimated_tokens: number;
  estimated_tokens_delta: number;
  user_message_uuid?: string;
  uuid: UUID;
  session_id: string;
};
```